The `config` argument of `client.beta.environments.create` describes the sandbox for Claude Managed Agents (beta) in the Anthropic Python SDK, and it is passed along with a `name`. The value below creates a cloud sandbox with `limited` networking and package managers allowed, so code running there can reach public package registries and code hosts. It lists no allowed hosts, which means web search and web fetch return no results or pages in this environment.

```python
environment = client.beta.environments.create(
    name="build-env",
    config={
        "type": "cloud",
        "networking": {"type": "limited", "allow_package_managers": True},
    },
)
```